**Repeated origin requests for custom connectors**

The origin request is the prompt in which Claude lists the websites that a custom connector's MCP App wants to embed and asks the user to allow them. A custom connector is one added to Claude by URL, and its embedded sites work for a limited set of organizations, not in every conversation. One approval is not final. Claude can ask again, for example in a new conversation, or when the developer declares an origin that the user hasn't seen listed. Keep the list in `frameDomains` short and stable for this reason.